A product launch engineer needs prices on a machined part that the plant has never bought. With no past orders to cite and no firm yearly number, she is tempted to leave that line of the request blank.

The bid-comparability reference in the Claude for Manufacturing plugin's supplier-quote-request skill advises against it. Where usage history is unavailable or the part is new, the quote request should say so rather than omit the volume. The reference offers sample wording: "New part, no usage history, initial order 500, annual volume not yet established".

A supplier can price against a statement like that, the reference says. It cannot price against silence and will assume the worst. The engineer should therefore write what she knows, including her own initial order size, and state openly that annual volume is not yet established.